Every few weeks an operations analyst finds that a vendor has redesigned its site and her automated routine has stopped working. Rocket Money faced the same kind of breakage with Rowan, its financial agent built on Claude, and paired deterministic code, which follows the same fixed steps on each run, with an agent that repairs it. Chase Adams, VP of AI Engineering, described the cycle: "A cancellation should be codified into a procedure a computer runs over and over until it breaks, usually because a website changed. At that point an agent steps in, figures out where it broke, self-heals the process, and turns it back into code so it can run on autopilot again." Routine runs stay in code, and the agent is called on when something fails.